# Design note: a silence reminder for a Claude Sonnet 5.5 harness

**Goal.** Keep users informed when Claude Sonnet 5.5 runs many tool calls on the Claude API without saying anything. The harness is the code that executes tools and sends results back to the model.

**Trigger.** The harness keeps a count of consecutive tool-calling steps that give the user no text and no progress update. This design fires at five.

**Message.** A one-turn reminder goes after the latest tool results as a turn-scoped system message, a beta feature. Its text is: "The user hasn't heard from you in a while: say in a few words what you're doing, then continue."

**Expected effect.** At `high` effort, and with a tool available for messaging the user, Claude Sonnet 5.5 responds with more frequent updates and shorter worst-case silences, at no measurable cost in task quality.

**Risk.** The model can mistake text that lands right after tool results for prompt injection, meaning malicious instructions planted in content it reads. Three sources of such text are known: a token countdown the harness appends to every result, instructions or context added on every step, and messages users send mid-turn. An occasional reminder shows up far less often than per-step text does.

**Rules that follow.**

- The harness sends at most two or three reminders in a turn that stays quiet.
- If the model reacts to a reminder as injected text, the frequency is lowered.
- When the user has also typed something, the reminder goes in its own mid-conversation system message after the user's words. The two never share a block.
- Sent reminders are never stripped from later requests. Retaining them keeps both the prompt cache and preserved thinking intact.